**When pre-chat data collection calls for an entry ID**

Some Zoom Virtual Agent web flows need to gather data before the chat starts, and campaign configuration may not be able to handle that collection. Those two conditions together are the only case in which the partner-built Zoom plugin, from the anthropics/knowledge-work-plugins repository, advises using an entry ID. The plugin names this approach the Entry ID Fallback Pattern.